**One of our customer's admins belongs to two Claude organizations. I assumed the user profile we send decides which one gets charged. Is that how Linked billing works?**

No, the customer decides. On the approval page at `auth.claude.com`, the person signs in to Claude if needed, selects an organization, and approves. The selected organization is the one that pays. The page offers only the organizations of the signed-in Claude account, so the person has to use an account that belongs to the intended payer.

Your user profile, the record that stands for the customer in your organization, gets connected to whichever organization is picked. Until your app is live, the approver must also set a spend cap for it. Linked billing is in beta as part of Claude Platform OAuth.